The Twelve Data connector for Claude exposes 24 tools in total. Nine of them concern prices and market data, and its Claude marketplace listing gives their names as follows:

```
get_price
get_quote
get_time_series
get_technical_indicator
get_earliest_timestamp
get_market_state
get_market_movers
get_market_cap
currency_conversion
```

Eight of these nine names begin with `get_`, while `currency_conversion` is the exception in this group.